**Review comments on a Python script that provisions a Claude API telemetry destination**

The pull request adds a script that registers an OpenTelemetry destination, so that the Claude API sends its spans to the team's observability platform. The author plans to run it with a Console Admin API key and to reuse that key in a nightly job that rotates the header credential.

```python
import anthropic

client = anthropic.Anthropic()

destination = client.organization.telemetry_destinations.create(
    endpoint_url="https://gateway.example.com/otlp",
    headers={"authorization": "Bearer YOUR_OBSERVABILITY_API_KEY"},
    traces={"content_mode": "metadata_only"},
    workspaces={"type": "all"},
)

print(destination.id)
```

**Approved: the call itself.** The method and its four arguments match the Anthropic Python SDK, and the returned object has the `id` that the script prints.

**Blocking: the credential.** The Claude API always refuses a Console Admin API key for changes to destinations. Swapping in another API key won't help by default, since those are refused too. Sign in to the `ant` CLI as an admin, or use an `org:admin` token for a service account with the admin role.

**Blocking: the nightly job.** It should send that `org:admin` token, not an API key. A refused key leaves the old credentials in the destination, and deliveries start failing when the observability platform revokes them.

**Requested: a size limit.** Add `max_content_bytes` to `traces`, set to a number of bytes that the observability platform accepts. Ports of this script spell the field `Traces.MaxContentBytes` in C# and Go, and `traces.maxContentBytes` in Java and PHP.

**Suggested: a test step.** The telemetry destinations API also has methods to list, test, change, and delete destinations, and to add or remove one workspace.

**For the description.** State that delivered traces are held by the chosen service, outside Anthropic, under that service's retention and access controls.